Eager to stop checking inventory by hand, Lucas asks for his warehouse report agent to run nightly at 2am, and he would like the timer set up first.

The launch-your-agent skill reverses that order. Even for scheduled work, it runs everything on Claude Managed Agents as ad-hoc sessions first. The scheduled deployment, which runs the agent on a cron timetable, is created last, once a session has passed the rubric, the list of criteria that defines a good result.

During the interview, the cron line and timezone are captured verbatim in the build sheet, the `build-sheet.json` and human-readable files that determine the configuration. Lucas's chosen hour also triggers a warning, because 2am falls inside the 1–3am DST (daylight saving time) window. The skill raises that warning only when a founder picks a time in the window, so a 7am schedule would not prompt it.